Web fetch on Claude Platform applies two URL rules to minimize data exfiltration. First, the URL must have appeared earlier in the conversation: in a user message, a client-side tool result, or a previous web search or web fetch result. A URL found only in Claude's own output cannot be fetched. Second, a URL that appears to contain a credential, such as an API key or password, cannot be fetched unless the credential appears in the system prompt or in the text of a user message. Residual risk remains even with both rules.